**Can't I just point the existing workspace at a customer's new user profile on Claude Platform? They're staying with us and I'd like to keep their files where they are.**

That isn't possible. The user profile attached to a workspace can't be changed, and files and other data don't move between workspaces.

For an end customer who stays, begin by setting up a new workspace for the new user profile and moving their requests to it. Only then deal with the old side: take what you need out of the old workspace, delete anything you have to erase, archive it, and delete the old user profile. Moving traffic first matters because archiving stops every request through the old workspace and can't be undone.